Before wiring Claude's member list into a library consortium's staff portal, a developer wants to try one raw request by hand. The consortium has a Claude Enterprise (claude.ai) organization, and he isn't sure which credential or headers the request takes.

User management calls to the Admin API need an Enterprise Admin API key, and that key must hold the scope, or permission, that matches the request. Listing members is a member `GET`, so `read:members` is the match. With cURL, the key travels in the `x-api-key` header, and an `anthropic-version` header goes with it. Here the two shell variables hold his key and his chosen API version:

```bash
curl https://api.anthropic.com/v1/organizations/users \
  -H "x-api-key: $ANTHROPIC_API_KEY" \
  -H "anthropic-version: $API_VERSION"
```

When he later moves to the SDK or the `ant` CLI, both send the key and the `anthropic-version` header for him.